**Q: Once Claude has read a large tool result, the input count drops back down on the next call, doesn't it?**

It didn't in the regular tool calling run of the Claude Cookbook's Programmatic Tool Calling (PTC) tutorial, published November 24, 2025. There, `claude-sonnet-4-6` worked with a mock expense API that returns large results. The response that requested budget checks took 51,744 input tokens and produced just 290 output tokens, 52,034 in total. The next response, the final analysis, was no smaller on the input side: 52,533 tokens in and 992 out, 53,525 in total. PTC targets this cost by having Claude write code in the Code Execution environment that removes irrelevant data before it enters the context window.